**`ClientCredentialsProvider` (MCP TypeScript SDK)**

`ClientCredentialsProvider`, exported by `@modelcontextprotocol/client`, authenticates a Model Context Protocol (MCP) client with a client secret and no user interaction. It is given `clientId`, `clientSecret` and `expectedIssuer`, which pins the authorization server allowed to receive the credentials. The literal secret below is a sample value; real secrets belong in a secrets manager, never in source code.

```typescript
import { ClientCredentialsProvider } from "@modelcontextprotocol/client";

const provider = new ClientCredentialsProvider({
  clientId: "my-service",
  clientSecret: "s3cr3t",
  expectedIssuer: "https://auth.example.com",
});
```